A parking-garage operator runs a Go service in which Claude answers drivers' questions about rates. The developer has wrapped each call in a homemade logging function and now wants to delete it in favor of something the company's dashboard understands.

OpenTelemetry tracing in the Anthropic Go SDK fits: the SDK can emit a span, a record of one operation in a trace, for each request it sends. Setup begins by getting the latest SDK, and its module path includes `/v2`:

```bash
go get github.com/anthropics/anthropic-sdk-go/v2@latest
```

A Go service that doesn't use the OpenTelemetry SDK yet needs two more paths, the SDK and the `stdouttrace` console exporter:

```bash
go get go.opentelemetry.io/otel/sdk go.opentelemetry.io/otel/exporters/stdout/stdouttrace
```

The console exporter prints spans so the developer can see them first. It is later replaced with an OTLP exporter that points to the operator's observability platform.